A freelance programmer is building a directory viewer for a sales team's collections of contacts in Zoom. Listing the collections is one feature, and opening a single one is another. He expects a view-only permission to cover both.

Zoom's classic OAuth scopes, the named permissions an app holds, divide it differently. Under the IM Group category of the classic scopes reference in the Zoom plugin for Claude (`anthropics/knowledge-work-plugins` repository), `contact_group:read:admin` lists just two APIs: "List contact groups" and "List contact group members". The "Get a contact group" API appears under `contact_group:write:admin`, not under the read scope. That write scope, described as "Manage all contact group information", also covers creating, updating and deleting a contact group and adding or removing its members. If his viewer calls "Get a contact group", the write scope is the one listed for it.